The NDA Review Standards Guide is one of two files that Claude produced in the Claude Academy example on reviewing non-disclosure agreements (NDAs). It is a Word document covering voice and tone, comment structure, severity definitions, standard terms, unacceptable terms, escalation triggers and a quality checklist. The second file is a Markdown file of project instructions, ready to paste into the custom instructions field of a Claude Project.